At a water-sports equipment wholesaler, a PHP script caches details of each Claude add-on and refreshes an entry only when its modification time moves. An administrator saved a new catalog helper build in claude.ai, and the script never noticed.

The build is a waiting version of a Claude Enterprise plugin: stored, but held for its content scan. Storing it might not change the plugin's `updated_at`, named `updatedAt` in PHP and Java and `UpdatedAt` in C# and Go. The plugin's scan field is no help either, because `content_scan` (`contentScan` in PHP and Java, `ContentScan` in C# and Go) on the plugin does not describe the waiting version.

The script should read the version itself, which is normally the newest one, through the Plugins API with an Enterprise Admin API key that has `read:plugins`:

```
GET /v1/organizations/plugins/{plugin_id}/versions/{version}
```